**Blocked with nobody at the keyboard**

An unattended round of `/claude-api hillclimb`, tuning a Claude-powered app, may find that the eval runner refuses to start because a hashed harness file has changed since the user last approved it. Clearing the block from inside that round is not allowed. The user has to see the diff first, agree to it, and record the new hash personally with `--approve-harness`. The eval scaffold's runner identifies this situation, a current hash that no longer matches the approved one, by exiting with code 2.